A staged rollout is planned for an architecture firm's design-review assistant: open conversations move from Claude Fable 5 to Claude Fable 5.2, with a rollback switch in case of trouble. The developer wonders whether the model's earlier reasoning survives in each direction.

It survives in only one. Reasoning travels in `thinking` blocks that the code passes back through the Messages API. Claude Fable 5.2 reads Claude Fable 5's blocks, so a conversation that moves from `claude-fable-5` onto `claude-fable-5-2` keeps its earlier reasoning. Claude Fable 5 can't read Claude Fable 5.2's blocks. On a rollback, the API drops the blocks that Claude Fable 5 can't read, the request succeeds, and the dropped input tokens aren't billed. Upgrading a live review is therefore safe for its reasoning, while rolling it back continues without what Claude Fable 5.2 worked out.